From her own logs, the developer of a climbing gym's route-description tool knows last month's token counts for Claude Haiku 4.5: 20 million input and 4 million output. She wants to predict the quantity that her marketplace invoice will show.

Claude Platform on AWS and Claude in Microsoft Foundry both follow the same three steps:

1. Anthropic rates token usage in USD at the standard per-model, per-feature rates of its model pricing table. Claude Haiku 4.5 costs $1 per million input tokens and $5 per million output tokens, giving $20 + $20 = $40.
2. Any negotiated discount is applied to that amount.
3. The result is converted to Claude Consumption Units (CCUs) at $0.01 USD each.

Without a discount, she should expect 4,000 CCU.